**Chicken-and-egg problem: how can the lead agent write subtask prompts for a codebase it hasn't seen yet?**

Anthropic's orchestration mode example for the Claude API handles this with a hybrid approach. The description of its `Workflow` tool, which takes a list of subtask prompts and runs them as parallel agents, includes this sentence: "A useful default is hybrid: scout inline first to discover the work-list, then fan out over it." Scouting inline means the lead model looks at the task itself before delegating anything. That first pass produces the list of work items, and the fan-out then covers that list. The wording presents hybrid as a useful default, placed alongside the quality patterns in the same description.